**Keeping Claude Desktop's policy when adding a managed-settings file**

Dropping a new `managed-settings.json` onto a Claude Desktop on 3P device that has no other Claude Code managed settings can make Claude Code disregard the managed policy values Claude Desktop sends to tasks and Code sessions. Code sessions that get `code` settings from a Claude apps gateway are the exception. A file that describes an internal service to the Auto mode safety classifier avoids the problem by including `parentSettingsBehavior` set to `"merge"`:

```json
{"parentSettingsBehavior": "merge",
 "autoMode": {"environment": ["$defaults", "Key internal services: the ticket tracker at tickets.example.corp"]}}
```